Sankey Diagram Maker is a plugin made by Pagespool and listed in the Claude marketplace on claude.com. Its job is to show where something comes from and where it goes. It does this as a Sankey diagram, a kind of flow picture in which each band is drawn as wide as the amount it stands for, so larger flows appear as wider bands.